**What is "multishot prompting," and would it fix the inconsistent structure of my Claude outputs?**

Multishot prompting, also called few-shot prompting, means including a few examples of what you want directly in the prompt. It suits your problem well. On current Claude models (Claude 4.6 and later models, and Claude Haiku 4.5), examples are one of the most reliable ways to steer three things: output format, tone, and structure. A few well-crafted examples improve both accuracy and consistency. If your app turns support tickets into summaries, for instance, show Claude several tickets along with summaries laid out exactly as you want them. Craft matters here, so choose examples that mirror your real use case and differ from one another.